**Solid findings, hints and the price of certainty**

Without enough money for a final confirming re-run, a Claude API speed study should say so up front and report only directions with approximate sizes, separating solid findings from hints and pricing what it would take to settle each one. Two habits stretch the money. Changes that cheapen later runs go first, caching being the example when input tokens make up most of a run's cost. Savings come from testing fewer tasks, never from removing the current setup that runs alongside as the baseline. That is how a measured latency search fits a small budget.